**How Runway judges whether people rely on Runway Agent**

Runway Agent is a creative agent from Runway that pairs Claude's reasoning with skills written by Runway's in-house Technical Artists. According to Anthropic's case study of the company, the number Runway cares about most for this product is how much of their work people trust the agent with over time.

That measure follows a pattern in how people adopt the agent. A new user tends to start small, trying a single shot or a quick idea. Runway sees real reliance in what happens later, when the same people return with larger and more important projects. Full ads, multi-shot films and campaign variations are the examples given.

One reported figure concerns this kind of larger output. The case study defines a finished piece as one with multiple shots plus voice, music or an edit. Since July, the share of Runway Agent video sessions that end in such a piece is up about 20%. The figure describes a proportion of video sessions, so it says how frequently a session reaches a finished result and does not count total sessions.

The case study also treats cost as part of the picture. Saved time accounts for only some of the change that Runway Agent brings. A finished piece costs far less to produce, and for that reason teams can take on creative work that used to be out of their reach.